The Message Batches API, prompt caching, and model choice are three ways to stretch the monthly API credits included with Claude Max, Ultra, and Team plans. The Message Batches API costs 50 percent less and suits work that doesn't need an immediate response. Prompt caching is for repeated context. Choosing a model that fits each task matters because monthly cost depends mainly on the model and on how often the application runs.